`ZoomMtg.BreakoutRoom.createBreakoutRoom` is the Zoom Web SDK method that creates breakout rooms, the smaller groups a host splits a meeting into. Its `data` field accepts two shapes, according to the Breakout Rooms reference in the Zoom plugin for Claude. A number creates that many rooms with auto-generated names (Room 1, Room 2, etc.), and an array of objects such as `{ name: 'Engineering' }` creates named rooms.

```javascript
// Create 5 rooms with auto-generated names (Room 1, Room 2, etc.)
ZoomMtg.BreakoutRoom.createBreakoutRoom({
  data: 5,
  success: (response) => console.log('Rooms created:', response),
  error: (error) => console.error('Error:', error)
});
```